Two levels of detail are kept for every end-of-semester handoff in Claude for Law School Clinics, the legal-clinic plugin in Anthropic's claude-for-legal repository. One is case by case: every active case gets its own memo, stored as `[case-id].md`. The other spans all the cases and records what is transitioning and who is passing it to whom. That cross-case rollup lives in the same semester folder inside `handoffs/` and is called `_summary.md`.